`version` in a Claude Code plugin manifest (`.claude-plugin/plugin.json`) holds a version string, which isn't checked against semver. Once set, it pins the plugin, so users stay on that version until the author changes the value. Three kinds of plugin are exempt from this pinning: one with a `command` source, one from a marketplace hosted on claude.ai, and one loaded in place from a marketplace that was added from a local path.

```json
{
  "name": "deploy-tools",
  "version": "1.2.0"
}
```